The IP Counsel Plugin (`ip-legal`) in Anthropic's claude-for-legal repository names six roles it is meant for. In-house IP counsel use it for enforcement decisions, clause review, portfolio oversight and freedom-to-operate (FTO) triage. IP paralegals or specialists handle portfolio and renewal tracking, clearance first passes and matter intake. Brand protection managers cover cease-and-desists, DMCA takedowns and watch-service follow-up. Trademark/copyright IP prosecutors get clearance, clause review and portfolio maintenance, but not patent claim drafting. Law firm IP associates use per-client matter workspaces, clearance and FTO triage, and clause review. Legal ops staff managing an IP portfolio use the registration tracker, renewal deadlines and open source compliance checks.